**The `draft/` directory of a Stable MCP extension**

The `draft/` directory, for example `specification/stable/<name>/draft/`, collects proposed changes to a Stable Model Context Protocol extension and lets implementers see them before they take effect. Under SEP-3392 (created 2026-09-25), the extension MAY change only by publishing a new revision together with, or after, the release of a new core protocol revision as Current. Extension Maintainer approval, a pull request approved by at least one Extension Maintainer who is not its author, is sufficient for that revision. The Core Maintainers do not review it.